API version `2026-10-21` marks a cut-off for TypeScript and Ruby agents on the Claude SDK tool runner (beta), and version 1.0.0 marks the same one for Python. Code on those releases compacts on the server (beta `compact-2026-01-12`, `compact_20260112` edit in `context_management`) or on demand (beta `compact-2026-09-04`, through `compactBeforeNextTurn()` from `@anthropic-ai/sdk` 0.127.0 or `compact_before_next_turn()` from `anthropic` 1.7.0). What they dropped is the runner's former client-side compaction option.